`CustomToolUseID`, `Content` and `IsError` are the properties that C# code fills on `BetaManagedAgentsUserCustomToolResultEventParams` to report a custom tool's outcome to a Claude Managed Agents (beta) session. The first is the call's ID. `Content` holds text blocks; substitute a placeholder such as "(no output)" when the text is empty. If the tool threw, put the failure message in the text and set `IsError` to true. The agent reads that message.

```csharp
BetaManagedAgentsEventParams result = new BetaManagedAgentsUserCustomToolResultEventParams
{
    CustomToolUseID = call.ID,
    Content = [new BetaManagedAgentsTextBlock { Text = string.IsNullOrEmpty(text) ? "(no output)" : text }],
    IsError = failed,
};
await client.Beta.Sessions.Events.Send(session.ID, new() { Events = [result] });
```